**Q: I'm new to administering Claude Code and I learn best from a concrete case. When Anthropic announced that admins could block models, what example did it show, and in which file?**

Anthropic's changelog entry "Admins can block specific models in Claude Code" is illustrated with a Claude Code file named `managed-settings.json`. The highlighted part of that file is the `deniedModels` setting, which in the example blocks the model `claude-opus-5-5`. `deniedModels` is the managed setting that admins use to block specific models, and it takes effect even when the list of available models in `availableModels` allows them. Under the example's configuration, `claude-opus-5-5` would be blocked even if `availableModels` permitted it.